**The native SDK gives my C++/CLI wrapper a buffer pointer and a length. What's the pattern for returning that to C# as a byte array?**

Allocate a managed array and copy the bytes into it. The UI Integration Guide for Zoom Video SDK Windows, part of the Zoom plugin in anthropics/knowledge-work-plugins, returns `nullptr` if the buffer is null or the length is zero or less. Otherwise it creates `gcnew array<Byte>(length)` and fills it with `Marshal::Copy`. The guide notes that the SDK may require the native buffer to be freed after the copy, which its sample does through the native object `m_pNative`.

```cpp
array<Byte>^ ReceiveData() {
    unsigned char* buffer = nullptr;
    int length = 0;

    m_pNative->receiveData(&buffer, &length);

    if (!buffer || length <= 0) return nullptr;

    array<Byte>^ result = gcnew array<Byte>(length);
    Marshal::Copy(IntPtr(buffer), result, 0, length);

    m_pNative->freeBuffer(buffer);  // SDK may require this
    return result;
}
```